**Q: Advisor model id for a listed agent under `multiagent_20261001`: which Terraform attribute?**

Read `items.multiagent.multiagent_20261001.advisor.enabled.model` from the `anthropic_beta_agents` data source in the Anthropic Terraform provider. It is a read-only String that holds the advisor model id. The parent attribute, `advisor`, says whether the session's primary thread can consult an advisor model, and it has two nested attributes, `disabled` and `enabled`. Only `enabled` carries a field, and `model` is the one field it has; the `disabled` schema lists none. This is separate from `items.model.id`, which identifies the model that powers the agent itself.